audit-xls is a skill for auditing spreadsheets for formula accuracy, errors and common mistakes, published in Anthropic's GitHub repository anthropics/financial-services within the earnings-reviewer agent plugin. It grades every finding on one of three severity levels: Critical, Warning or Info. The grade goes in the Severity column of the findings table that Claude produces when it reports the audit.